A passing test is the point at which an Amazon S3 bucket becomes usable in a workspace, and that test closes a four-step sequence. The first three steps are cloud-side work: changing your cloud organization's policies to permit access from select external accounts, creating the bucket with its encryption key, and creating roles that grant Anthropic access. The fourth moves to the Claude Console, where you connect the bucket and run the test. Together these steps make up the Console setup of customer-owned storage, the Enterprise Frontier Safeguards (beta) feature for Sealed Safety Data.